**Matching thinking depth to the task on the Claude API**

A developer who wants faster, cheaper tool-using requests from Claude Sonnet 5.5 should pick `"low"` or `"medium"` and accept shallower reasoning. For the most difficult problems, `"xhigh"` and `"max"` are the levels to use, and a request that names no level gets `"high"`. A thinking token budget is not the control, since current models do not have one. At lower levels, adaptive thinking may skip thinking altogether on easy requests. The level is set through the `effort` key of `output_config`, written in the Python SDK as:

```python
output_config={"effort": "xhigh"}
```